**My launcher enters a sandbox before starting Claude Code, and now sessions open in the wrong project. Why would that happen?**

Claude Code works in whichever directory it starts in, so a launcher that changes directory can put a session in the wrong project. A script set with `CLAUDE_CODE_PROCESS_WRAPPER` (v2.1.208 or later, ignored on Windows) must run its closing `exec "$@"` from the directory where the script started.

When the launcher has to enter a namespace or sandbox that resets the working directory, change back to the starting directory inside it, before the `exec`. If that namespace or sandbox also resets the environment, re-export the inherited environment verbatim inside it, since session tokens and the model and provider selection travel there.